To understand usage customer by customer, a third-party platform offering Claude can look at three things per linked customer: how many requests were made, how many tokens were used and which models were used. The figures appear in Console, and the Usage and Cost Analytics API (beta) provides them programmatically. This reporting is part of linked billing, the Claude Platform's beta feature for billing a platform's customers directly.